**Which role do tool results go under in a Claude API conversation?**

*Claude asked for the tool, so I assumed its output belongs on Claude's side of the history. I've been appending it as an assistant message. Is that right?*

It belongs on the other side. Claude's response, including its tool requests, goes into the history as an assistant message. The results that your code produces by running those tools go back to Claude as a user message. With your own Python helpers for appending to the `messages` list and running tools, the order looks like this:

```python
add_assistant_message(messages, response)
tool_results = run_tools(response)
add_user_message(messages, tool_results)
```

Here `response` is the message that Claude returned. After these steps, you call Claude again with the updated history.